A three-person team making a fitness coaching app capped monthly spending on their default workspace, the one every Claude Platform organization starts with. Costs passed the cap anyway, in a month full of prompt testing in the browser and long-running agent trials.

A spend limit on the default workspace might not count or stop certain usage there. That usage includes the Claude Console, such as the playground, and Claude Managed Agents sessions. It also includes Claude Code or Claude Desktop when a member signs in with a Claude Console account and uses the default workspace. The team's playground testing and agent sessions are both on that list.

The organization's spend limit does apply to all of this usage. For a ceiling that covers these activities, the team should rely on the organization-level limit and treat the default workspace's limit as possibly incomplete.